# Worked example: adding a row to a Notion database

This example follows the Notion API reference in the notion-api skill of Anthropic's claude-tag-plugins repository. The goal is to add a row when only the database's ID is known. In this API, a database is a container, and each of its data sources owns a schema and rows. A row is a page.

**Step 1: find the data source.** `GET /databases/{id}` returns the container, including `data_sources: [{id, name}]`. The needed ID is at `data_sources[].id`.

**Step 2: read the schema.** `GET /data_sources/{id}` returns `properties{}` and a `parent`. For a data source, that parent points back to the container database:

```json
{"type": "database_id", "database_id": "..."}
```

This shape belongs to the data source. It is not the one to send when creating the row.

**Step 3: create the row.** `POST /pages` takes a body of `{parent, properties, children?, icon?, cover?}`. A page that is a database row has a `data_source_id` parent, and the reference names this as the parent to use when creating rows:

```json
{"type": "data_source_id", "data_source_id": "..."}
```

The ID from step 1 replaces the second placeholder value, and `properties` holds the row's values, keyed by property name.

**Check the ID before sending.** According to the reference, every Notion object has a `parent`, which is set a single time during creation and can't be changed via the API. When `data_sources` lists more than one entry, the `name` of each entry helps identify the right one before step 3, since a row cannot be given a different parent later through the API.